In the readability addendum for Claude Fable 5, a prompt passage about communicating with the user, the final message after unattended work counts as the user's first look at it. Whether the run lasted overnight or across many tool calls, the message starts with one sentence on the outcome. The one or two things needed from the user follow, each explained as if new. Working vocabulary is dropped unless re-introduced. Sentences are complete, terms are spelled out, and every file, commit, flag or identifier gets its own plain-language clause. Clear beats short when they conflict.